**Q: Who gave the talk called "The capability curve" at Anthropic's developer conference, and when was it?**

Alex Albert of Anthropic gave it. "The capability curve" was a session at Code w/ Claude 2026 San Francisco, Anthropic's developer conference, and it took place in San Francisco, USA, on May 6, 2026. The slot ran for half an hour, from 05:35PM to 06:05PM. Albert was the only speaker listed for the session, whose subject was the fast-rising capability of frontier models and its meaning for developers building on Claude.